A travel company's agent fills in booking sites using Claude's browser use toolset. The first version failed on large page captures. The developer shrank the captures, and now the clicks land above and to the left of the buttons.

With the computer use and browser use toolsets, the application owns both directions of scaling. On the way in, it resizes each screenshot or zoom image to fit the model's limits before returning it in a `tool_result`, since the Claude API rejects an oversized one with a validation error. On the way out, it scales Claude's coordinates back to the screen's dimensions, because they describe the smaller image. The developer had skipped the second step, shown here in Python:

```python
# sent_w, sent_h: size of the resized screenshot returned to Claude
screen_x = x / sent_w * screen_w
screen_y = y / sent_h * screen_h
```